**I flipped the .gitignore option in Claude Code's `/config`, but I can't find it in my settings.json, and the `@` picker acts the same. Where did it go?**

The **Respect .gitignore in file picker** toggle in `/config` writes `respectGitignore` to `~/.claude.json`, not to a `settings.json` file, which is why you don't see it there. The key controls whether the `@` file picker leaves out files matching `.gitignore` patterns, and its default is `true`.

The value in `~/.claude.json` is a fallback: Claude Code uses it when no settings file sets the key. If the toggle seems to do nothing, check whether `respectGitignore` is set in `~/.claude/settings.json`, `.claude/settings.json`, `.claude/settings.local.json`, or your organization's managed settings.